A user who wants a stock screen but supplies no criteria should get a question back from Claude about what they are looking for, covering long/short, sector, style or theme. A user who does supply criteria, such as 'undervalued midcap tech', should have them used for the screen:

```
/screen undervalued midcap tech
```

That example phrase comes from the argument hint of the command that sets these rules, `/screen`, found in the equity-research plugin of Anthropic's GitHub repository anthropics/financial-services.